**The Zoom plugin's Unreal skill is one I invoke myself, like `/start` or `/debug-zoom`, right?**

No. In the partner-built Zoom plugin in Anthropic's knowledge-work-plugins repository, `/start` and `/debug-zoom` are explicit slash workflows, but the `zoom-meeting-sdk-unreal` skill, which covers the Zoom Meeting SDK for Unreal Engine, is marked as not user-invocable. Its frontmatter, the metadata block at the top of its SKILL.md file, sets that flag and lists five trigger phrases:

```yaml
user-invocable: false
triggers:
  - "meeting sdk unreal"
  - "zoom unreal sdk"
  - "unreal zoom wrapper"
  - "blueprint zoom sdk"
  - "unreal meeting integration"
```

Four of the phrases contain the word "unreal," and the remaining one, "blueprint zoom sdk," refers to the Blueprint wrappers that the skill covers alongside C++.